**Q: Been doing tool use for a while, just confirming the ordering: after a text editor tool `view` call, what does the next `messages.create` look like in the Python SDK?**

Send the same `tools` list again, with three messages in this order: the original `user` prompt, the `assistant` turn with both its `text` and `tool_use` blocks, and a `user` message that holds the `tool_result` block. Here `file_contents` is the text your application read from disk.

```python
client = anthropic.Anthropic()

response = client.messages.create(
    model="claude-opus-5-6",
    max_tokens=1024,
    tools=[{"type": "text_editor_20250728", "name": "str_replace_based_edit_tool"}],
    messages=[
        {"role": "user", "content": "Please fix the syntax error in primes.py."},
        {
            "role": "assistant",
            "content": [
                {"type": "text", "text": "Let me look at the file first."},
                {
                    "type": "tool_use",
                    "id": "toolu_01AbCdEfGhIjKlMnOpQrStU",
                    "name": "str_replace_based_edit_tool",
                    "input": {"command": "view", "path": "primes.py"},
                },
            ],
        },
        {
            "role": "user",
            "content": [
                {
                    "type": "tool_result",
                    "tool_use_id": "toolu_01AbCdEfGhIjKlMnOpQrStU",
                    "content": file_contents,
                }
            ],
        },
    ],
)
```